**Q: Tidying up our GitHub org. Does deleting the policy file in `claude-config`, or removing the Claude GitHub App from that repo, affect Claude Approvals anywhere else?**

Both actions do. The organization's rules stop applying if you delete the organization policy file or remove the Claude GitHub App from the config repository.

Handle either one like turning the policy off. Beforehand, remove each `"@name"` (shared local) and `org/<name>` (shared classifier) reference to the config repository from your repositories' policy files. In each repository that will be left with no rules, also check how GitHub treats stale approvals and stop requiring the **Claude Approvals** check. After the deletion or removal, dismiss Claude's approving reviews on open pull requests in those rule-less repositories.